A finance team that wants to know what its Claude Console organization spent on tokens, on web search and on code execution can pull those figures programmatically. They come back as strings holding decimal values, counted in cents of US dollars, so an amount has to be divided by 100 to be shown in dollars. The place to request this service-level cost breakdown is the Cost API at `/v1/organizations/cost_report`, which belongs to Claude Platform's legacy Usage and Cost API.